**Two kinds of tool result in one conversation**

A search request and an ordinary tool call from Claude need different answers. Ordinary calls, such as one to `get_stock_price`, are run by the application, and the output returns as a JSON string:

```python
{"type": "tool_result", "tool_use_id": tool_use_id, "content": result_string}
```

Search requests instead receive `tool_reference` blocks, each of which names a matching tool, in the same `content` field. The Python loop in the Claude Cookbook recipe "Tool search with embeddings," dated November 24, 2025, tells the two apart by the tool's name alone, testing `tool_name == "tool_search"`.